**Named administrators (Red Team Access and Specialized Access)**

Named administrators are the only people allowed to change who and what has access to a Granted Workspace, the workspace covered by a grant in Anthropic's Cyber Verification Program. Under Red Team Access and Specialized Access, they alone may add members, change roles, or create workload identities or credentials on that workspace. The restriction is part of the Approved Users requirement at both access levels.